**Q: When does Claude list individual rep actions in a Common Room report, and how many at a time?**

The manager-report skill in the Common Room plugin has Claude drill down to individual actions only when asked, or for five rows when preparing a 1:1 with one rep. The drill-down query keeps the same filters as the report and uses these settings:

```
metrics: ["actions"]
groupBy: ["action"]
```

The `limit` is 25 at most, because larger pages exceed the response size. Drill-downs are not for counting: the skill says never to page through action rows to count things, since `commonroom_query_analytics` totals on the server.